`Claude Code refuses the marketplace name "<name>"` is what `claude plugin list` and `/plugin` report when a registered plugin marketplace stops loading because its name imitates an official one. The message tells you to remove the marketplace. Removal also uninstalls its plugins and deletes their data, options, and secrets where it can. This named refusal message requires Claude Code v2.1.282 or later.